A chess coaching app's load balancer sends each turn of a lesson to either Claude Fable 5.1 or Claude Fable 5.2 at random. Logs show no failures, so the developer concludes that both models see all the analysis done so far.

Clean logs prove nothing here, because the loss is silent. Reasoning is carried in thinking blocks, and compatibility between these two models runs one way:

| Switch | Result |
| --- | --- |
| Claude Fable 5.1 to Claude Fable 5.2 | Reasoning is kept |
| Claude Fable 5.2 back to Claude Fable 5.1 | Reasoning that Claude Fable 5.2 added is dropped |

Claude Fable 5.1 can't read the newer model's thinking blocks, so the Claude API removes them and returns no error. To preserve the analysis, the router should hold a lesson on Claude Fable 5.2 once it has landed there.